The deploy pipeline for a concert-venue's setlist archiver takes 25 minutes. Its developer finished the **Connect workload** wizard in the Claude Console, kicked off a deploy, and came back to find the connection test had stopped waiting. He is about to start over from scratch.

There is no need. Once the wizard creates the Workload Identity Federation issuer, service account, and federation rule, it listens for 15 minutes for a successful token exchange, in which the workload trades its identity provider's JWT for an Anthropic access token. Triggering one within that window confirms the setup.

When the 15 minutes pass without an exchange, all three resources remain in place. He can wait for the deploy to finish, open the federation rule's detail page, rerun the test from there, and then have the archiver trigger an exchange.